**Q: What does a minimal ticket classification prompt for Claude look like, and how do the variables get filled in? Python.**

The Claude Cookbook guide "Classification with Claude" uses this template for insurance support tickets with Claude Haiku 5.5:

```python
prompt = (
    textwrap.dedent("""
    You will classify a customer support ticket into one of the following categories:
    <categories>
    {{categories}}
    </categories>
    Here is the customer support ticket:
    <ticket>
    {{ticket}}
    </ticket>
    Respond with just the label of the category between category tags.
    """)
    .replace("{{categories}}", categories)
    .replace("{{ticket}}", X)
)
```

Category definitions go inside `<categories>` tags and the ticket goes inside `<ticket>` tags, which lets Claude parse each part easily. The closing line limits the reply to a tagged label. Python's `.replace()` fills both placeholders: `categories` is the string of XML category definitions, and `X` is the ticket text.